**Checking access before building a course-progress report**

A freelance developer named Tomasz has two clients who both want a report of staff progress in Claude Academy courses. One is a retailer with a Claude Enterprise organization, and the other is a startup with a Claude Platform (Claude Console) organization. Before quoting the work, he needs to know who can get the data.

The data comes from the Claude API's List Academy Enrollments endpoint, `GET /v1/organizations/academy/enrollments`, where each enrollment is one member's progress in one course. That endpoint serves Claude Enterprise organizations only, so the startup cannot use it. The retailer qualifies unless it has HIPAA readiness enabled, since organizations with that setting are excluded too. For the retailer, Tomasz should ask an administrator for the credential that the endpoint accepts: an Admin API key with the `read:academy` scope.